**If we change a workspace's retention settings down the road, do the request copies stored under Enterprise Frontier Safeguards get wiped?**

They don't. Changing workspace or organization settings afterward leaves any copies that were already kept in place.

Those copies come with getting access to Enterprise Frontier Safeguards (EFS, in beta), including on Claude Models on Google Cloud (Anthropic managed). A workspace configured to retain data may hold copies of your API requests and responses, whether it retains them in Anthropic-managed storage or in your own bucket. Being kept doesn't make a copy visible to your team. Your people can read one in just two cases: you have connected **Safety Case and Transcript storage**, or Anthropic has flagged the copy for your review.